Reusing filenames or URLs as request labels in a Claude batch often breaks the format rules: `report.pdf` contains a period, and a long URL has colons and slashes and can exceed 64 characters. A valid label matches `^[a-zA-Z0-9_-]{1,64}$`, which allows letters, digits, underscores and hyphens from 1 to 64 characters, so `report_pdf` works. The label also has to be unique. On the Message Batches API, which processes Messages requests asynchronously, this label is the request's `custom_id`.